The Zoom plugin's team-chat skill, part of the partner-built plugins in the anthropics/knowledge-work-plugins repository on GitHub, has a security page with a heading called Operational. One of the practices listed there is to add rate limiting, a cap on how many requests are accepted over a period of time, on the webhook endpoint of a Zoom Team Chat integration.